**Code review: scheduled certificate renewal for MCP Tunnels on Docker Compose**

The change under review adds a nightly job to an MCP Tunnels (private beta) deployment. The job runs the setup binary, which on Compose executes inside the MCP Gateway container.

```shell
export API_TOKEN=$(cat /etc/mcp/api-token)
docker compose run --rm setup renew-cert
```

**Comment 1: drop the API token.** `setup renew-cert` issues a new server certificate signed by the stored CA and makes no API call. The token belongs to `setup init`, which creates the tunnel and registers the CA. That subcommand requires `--api-url` (or `API_URL`) and `--api-token` (or `API_TOKEN`), a token with tunnel scope.

**Comment 2: set the output.** `--output` takes `dir:/path` or `k8s-secret:NAME`, and both subcommands default to `k8s-secret:mcp-gateway`. This deployment is Compose, so pass `--output=dir:/data`.

**Comment 3: add a threshold.** `--renew-before` defaults to `0`, which means always renew, so this job would replace the certificate every night. With `--renew-before=720h`, the command does nothing while more than 30 days remain.

**Comment 4: the duration can stay as it is.** `--cert-duration` defaults to `2160h` (90 days) for both `init` and `renew-cert`. The setup binary generates an RSA 4096-bit server certificate with a wildcard SAN, while its ECDSA P-256 CA is valid for 5 years.

**Comment 5: this job does not rotate the tunnel token.** Token rotation is triggered by giving `setup init` a new value for `--token-version`, a change-detection string with no default.

Suggested replacement:

```shell
docker compose run --rm setup renew-cert --output=dir:/data --renew-before=720h
```

No restart step is needed, because the gateway polls the certificate file every 30 seconds and reloads it when it changes.